Data export in Claude is available on the web and in Claude Desktop. The export includes your saved monthly recaps, the summaries of how you've used Claude that are offered on Free, Pro, Max, and Ultra plans. It leaves out recaps you deleted and certain recaps the app hides, such as one replaced by a newer recap for the same months. The recap can also be viewed in Claude for iOS and Android.